# Step-by-step build: from no tracing to labeled, content-recording traces (Anthropic C# SDK)

A recipe-suggestion console program calls Claude through the Anthropic C# SDK. Three edits add OpenTelemetry spans, record content in them and group calls by conversation.

**Edit 1: collect spans.** A tracer provider gathers spans from named sources and sends them to an exporter. Register it ahead of the first call that should be traced.

```csharp
using Anthropic;
using Anthropic.Core;
using OpenTelemetry;
using OpenTelemetry.Trace;

using var tracerProvider = Sdk.CreateTracerProviderBuilder()
    .AddSource("com.anthropic.sdk.csharp*")
    .AddConsoleExporter()
    .Build();
```

The console exporter prints each span.

**Edit 2: record content.** This setting belongs to the client's `OpenTelemetry` property and is made at construction. `OpenTelemetryContentMode` is the reason for importing `Anthropic.Core`.

```csharp
AnthropicClient client = new()
{
    OpenTelemetry = new() { Traces = new() { ContentMode = OpenTelemetryContentMode.Content } },
};
```

**Edit 3: label a conversation.** The conversation ID uses a different entry point, the `OpenTelemetryRequest` option. `WithOptions` applies it and returns a client, and that conversation's calls go through the returned client.

```csharp
var conversation = client.WithOptions(options => options with
{
    OpenTelemetryRequest = new() { ConversationId = "conv_42" },
});
var message = await conversation.Messages.Create(parameters);
```

Edits 2 and 3 show both of the SDK's settings entry points. `OpenTelemetry`, set when the client is created, holds the content mode and can also turn spans off. `OpenTelemetryRequest`, applied with `WithOptions`, holds the conversation ID.